**`text_delta` and `input_json_delta`**

`text_delta` and `input_json_delta` were the two delta types that the reference answers in the Claude Cookbook guide "Retrieval augmented generation" (July 2, 2024) named for streamed Claude API responses. A delta is a change applied to a content block as the response streams. The guide's recorded evaluation treated both names as required: its judge, Claude 3.5 Sonnet, rejected a generated answer that identified the text delta and left the other type unspecified.